**Q: In the MongoDB cookbook for Claude Managed Agents, can the agent see my database connection string?**

It depends on the path. According to the `mongodb_on_cma` README in Anthropic's claude-cookbooks repository, the notebook's connection pattern keeps the MongoDB credential, `MONGO_URI`, on your side of the boundary. `pymongo` runs in the notebook's host-side handlers, never in the agent context or its sandbox. The cookbook, "Fraud Review Agent with MongoDB Atlas and Claude Managed Agents", also has a separate Path B that works differently. Its Docker image in `self_hosted_sandbox/` puts `pymongo` inside a self-hosted sandbox, where the agent queries MongoDB from `bash` and `MONGO_URI` is an ordinary container environment variable.